An IT administrator, Gareth, drafts a simple rule for staff: any assistant add-on with plenty of downloads on a well-known package site is approved.

That rule does not hold up for local Model Context Protocol (MCP) servers, which run as ordinary processes with the user's privileges. A registry listing is not an endorsement. Docker Hub, ghcr.io, npm, PyPI, and NuGet will host almost anything, and a popular or well-named package is not guaranteed to be safe or current. Restricting staff to a curated MCP catalog helps only partly: such catalogs describe their own vetting as best-effort, so curation reduces risk without taking on accountability for what someone runs.

Gareth replaces the download count with provenance checks made before installation: identify the publisher, verify the exact package name, pin the version, and prefer artifacts that carry provenance metadata such as signatures.